**Reapplying Terraform for EFS customer-owned storage**

Running the same Terraform apply again completes a first apply that failed partway while setting up customer-owned storage for Enterprise Frontier Safeguards (EFS, in beta). The repeat run creates whatever is missing. A different remedy applies when your own AWS account already has the bucket from an earlier apply. In that case keep the bucket name, and either restore the folder's state or run `terraform import`.